Imagine a Claude Managed Agents session whose agent delegates to a subagent, consults its advisor, and is later archived. The subagent completes its task and goes `idle`, without terminating. The advisor's thread ends with the consultation, producing the beta webhook `session.thread_terminated`; workflow run threads produce it too, when the server archives them by the end of the run. The end of the primary thread at archival surfaces solely through `session.status_terminated`.